**Skills feel like tools to me, so I appended the Excel one to my `tools` list next to code execution. Is that where it goes?**

No, move it. In a Claude Messages API request, Agent Skills aren't declared in the `tools` array. They have their own place: a `skills` list inside the `container` parameter, and that list determines which Skills Claude can use. The `tools` array still has a job, which is to hold the code execution tool that Skills require. With the Python SDK, the two arguments sit side by side in `client.messages.create`:

```python
container={
    "skills": [{"type": "anthropic", "skill_id": "xlsx", "version": "latest"}]
},
tools=[{"type": "code_execution_20260521", "name": "code_execution"}],
```

Here `container.skills` offers the Excel Skill, and `tools` switches on code execution. The request's `model` must support the code execution tool.